**Q: Hardcoding the path to my script in a Claude Code plugin hook is fine as long as it works on my machine, right?**

A: The hook-development skill in Anthropic's plugin-dev toolkit says otherwise. Step five of its implementation workflow is to use `${CLAUDE_PLUGIN_ROOT}` for all file references in a plugin's hooks. Its best-practice list recommends that variable for portability and puts hardcoded paths under the things to avoid. A command hook, meaning a hook that executes a bash command, refers to its script like this:

```json
{
  "type": "command",
  "command": "bash ${CLAUDE_PLUGIN_ROOT}/scripts/validate.sh",
  "timeout": 60
}
```

The word "all" in that step means the rule covers every file that the hooks refer to.